Connected apps get checked every few hours by Claude Duet, so your Google Calendar can be read without a request from you prompting it. Claude Meetings (beta) is the other special case: it draws on the same calendar connection and operates in a different way. Outside those two, a request has to call for calendar information before Claude reads anything through the Google Calendar connector.